The CoDesign plugin runs locally and needs no account, according to its Claude marketplace listing. CoDesign is a design engine for AI agents like Claude Code, Codex and PI. In the listing's inventory of what is included, the component named Codesign carries the label "Runs on your computer", which matches the description of the plugin as a whole.